After an acquisition, a machinery manufacturer owns two parts-lookup assistants, one on Google Cloud Vertex AI and one on Microsoft Foundry. An engineer wants to copy a beta setup from a Claude API sample into both and test for invalidated reasoning.

Two things need establishing first: the model and the platform. The preserved-thinking check, which matches each replayed `thinking` block to the conversation that produced it, applies only to models with preserved thinking: Claude Fable 5.2, Claude Mythos 5.2, Claude Fable 5.1, Claude Mythos 5.1, Opus 5.5+, Sonnet 5.5+ and Claude Haiku 5.5.

The platform can be the Claude API, Claude Platform on AWS, Amazon Bedrock, Google Cloud Vertex AI or Microsoft Foundry. Those that offer the related betas use the same names, such as `thinking-binding-controls-2026-08-01`, but take them differently. The engineer should confirm availability and the way to pass a beta in each platform's own documentation.